To get Business Associate Agreement (BAA) coverage for Cowork, unified Claude, cloud sessions, cloud scheduled tasks, or Remote Control, a Claude Enterprise organization can't rely on zero data retention (ZDR) for Claude Code, which brings only Claude Code (local mode) under the BAA. The intended replacement is the unified HIPAA configuration. Applying that configuration leaves ZDR in place rather than removing it, so the first step is talking to your Anthropic account team, before any change. Organizations that prefer to keep their ZDR-based access should leave the configuration unapplied.